A mushroom-foraging guide runs on Claude Sonnet 5.6 with Claude Sonnet 5.5 as its only backup. One question comes back with `stop_reason: "refusal"`, with no error and no sign that the backup was tried.

The guide uses Claude API message threads (beta header `message-threads-2026-08-12`), so the server rebuilds the stored conversation before calling a model. With server-side fallback, the API has to rebuild it for the fallback model as well. When it can't, it passes over that model and reports no error. It might skip Claude Sonnet 5.5 on a Claude Sonnet 5.6 thread, or Claude Opus 5.5 on a Claude Opus 5.6 thread. If the requested model refuses and no fallback model remains, the app receives that refusal.

To reach a skipped model, send the full conversation in a request with no `thread` parameter. The refused thread itself shouldn't be continued.